**Say a customer's billing fails mid-session. Will the Claude API quietly fall back to my organization so the request still completes?**

There's no automatic fallback. Under Linked billing, the beta Claude Platform OAuth feature that charges usage to a customer's Claude organization, a request that Anthropic can't bill to the customer is refused, and your organization is never billed in the customer's place. If you want the user to get a response anyway, resend the refused request as one you pay for, with `bill_to` set to `self` in `billing_policy` or with `billing_policy` left out. That resend isn't possible if Anthropic has limited your organization to billing customers.